An operations page for a fleet-maintenance scheduler lists dozens of agent sessions, each with its tokens and cost so far. The page has no live connection to any of them. Its current workaround pulls each session's whole event history and hunts for the latest usage entry.

Claude Managed Agents offers a shorter path. The cumulative totals carried by the `session.usage` event also live on the session object, in its `usage` field. A page that already has the session object can read the totals there, including `list_cost` (`{amount, currency}`, rounded to the nearest cent) and `active_seconds`, without scanning events.

The event suits code that is already reading the session stream, and the `usage` field suits code that looks at a session on demand. Neither is the way to enforce a spend limit. For that, the scheduler should set a session budget, since the platform checks it before each model request.